A Claude organization that wants to trade review depth against spend in Claude Code Review does so with one control: the more thorough a pull request review is, the more it costs. Only an Owner or a Claude Ship admin can change it, on the Claude Ship page of Organization settings on claude.ai, where they choose an organization-wide default and, where needed, a different value for a particular repository. That control is called the review level.